**We're upgrading to Claude Sonnet 5.6 across several deployments, and each one runs slow tools asynchronously. Is there a platform where the upgrade loses that support?**

One: Amazon Bedrock. Its list for async tools, the Messages API feature that keeps a slow tool call open with a `status: "running"` result, includes Claude Sonnet 5 and 5.5 but omits Claude Sonnet 5.6.

Every other platform that offers async tools lists Claude Sonnet 5.6. Those are the Claude API, Claude Models on Google Cloud (Anthropic managed and Google managed), Microsoft Foundry (hosted on Anthropic and hosted on Azure), Claude Platform on AWS, and Amazon Bedrock (bedrock-runtime). The bedrock-runtime offering is distinct from Amazon Bedrock here, and its support runs through InvokeModel only, not Converse, and isn't available in AWS GovCloud.